Yesterday Solveig's pull request merged, and her terminal is still on that branch. She asks Claude for a follow-up with `claude --cloud` and sees a line beginning `Branch <name> is not on GitHub`, with her branch's name filled in. She knows she pushed it last week.

Claude Code prints this line when, for example, GitHub deleted the branch after its pull request merged, or the branch was never pushed at all. The cloud session still starts, from the starting point that the line names. Solveig decides by checking that point. If it holds what her task needs, she keeps using the session as it is. If something is missing, she pushes the branch and starts a new cloud session, which then clones her branch.